Which directory you're in matters when swapping self-hosted Claude Managed Agents stacks during a Docker Compose rollback. Shutdown happens in the new release's Compose directory, sandboxes ahead of everything else. Startup happens in the old release's Compose directory, and the command there holds until the server is ready.

```bash
# New Compose directory
docker compose stop sandbox
docker compose down

# Old Compose directory
docker compose up --build -d
```